Emptying the context window in Claude Code does not cost you the earlier conversation, because it is saved as a session of its own. Two routes lead back to it. `/resume` is one, and the previous-session entry in the rewind menu is the other, although that entry works only within the same Claude Code process. The command that gives you the empty context and saves what came before is `/clear`.